An accountant once told Claude it could keep clearing old mail without checking with her. Now she wants that permission gone, so she plans to disconnect Microsoft 365 from Claude Desktop and sign back in with her other account.

That won't work. With the local Microsoft 365 connector in Claude Desktop 20.12914.0 or later, a lasting approval for a write tool (such as **Allow for all tasks** or **Always allow**) stays when the user disconnects the connector or signs in with another account.

While it stays, text that Claude reads, such as an email, can lead Claude to use the approved tool again with nobody asked. The eligible tools include those that delete mail and files, create mail filters, and make sharing links. Her administrator can restore a prompt on every call by setting the tool to `"ask"` in the connector entry's `toolPolicy`.